**"While you're here, write me a contact form"**

People who build sites with a small website-maker keep asking its Claude-powered help assistant for HTML snippets and for long About-page essays. The team thinks granting these requests would be a friendly extra on top of answering questions about the product.

The extra carries a consequence. Claude Platform classifies each offering as promptable or non-promptable by what end customers can do. A support assistant is non-promptable if it answers only from the developer's help content and declines everything else. It is promptable if end customers can also have it write code or an essay.

For the non-promptable label, the assistant explains how to add a form using the help articles and declines to write custom code or prose. If the team enables snippets and essays, the same assistant is classified as promptable.